**Q: If the sandbox is broken on one of our SSH hosts, can Claude Desktop on 3P block the session, or do we just have to hope every machine is set up properly?**

You have two controls. For SSH remote sessions in Claude Desktop on third-party (3P), administrators can check the sandbox status on the remote host, and they can refuse sessions on a host without a working sandbox. The host is the place that matters, because in an SSH remote session the Claude Code engine runs there, along with every file read, edit, shell command, and git operation. On a Linux or macOS host, the engine and the shell commands that it starts run as the SSH user. These sessions require Claude Desktop 1.40609.0 or later.